Cowork in Claude Desktop is covered as an Eligible Service under Anthropic's Business Associate Agreement (BAA) on one condition: the Claude Enterprise organization must have the HIPAA configuration applied to both Claude Code (local mode) and Cowork (local mode). The coverage holds for versions of the BAA accepted after 12/2/25. When the configuration has not been applied, members can still use Cowork in Claude Desktop, but the BAA does not cover it.